A Microsoft Graph `403` or a permission error from the tools of the local Microsoft 365 connector in Claude Desktop on 3P points to a missing scope. Either the scope that the tool needs isn't consented on the connector's Microsoft Entra app registration, or an explicit `scope` list in the connector's managed configuration entry excludes it. Add the scope in both places, the app registration and the entry, and grant admin consent.